**Decision guide: what to do after Claude Code finishes a turn**

Once Claude completes a request, the session's context holds tool calls, tool outputs and instructions. Anthropic's April 15, 2026 guide on Claude Code session management and 1M context treats this moment as a branching point with five options. Sending another message is the natural default, and the other four options are tools for managing context.

**Is it the same task, with context that still matters?** Continue. Everything in the window is still load-bearing, so there is no reason to pay to rebuild it.

**Did Claude take a wrong path?** Consider `/rewind` (Esc Esc), which the guide says is often better than correcting. When Claude has read files and tried something that failed, the better move may be to skip "that didn't work, try X instead," go back to just after the reads, and re-prompt with what was learned. The useful reads stay and the failed attempt is dropped.

**Is the task unfinished but the session cluttered?** Use `/compact <hint>` to summarize and keep going on top of the summary.

**Is the next job genuinely new?** Use `/clear`. The user writes down the goal, the constraints, the relevant files and the approaches already ruled out, then starts clean. It takes more effort than `/compact`, but it gives control over exactly what carries forward and zero context rot, the performance decline that comes with growing context.

**Will the next step produce lots of output where only the conclusion counts?** Use a subagent. Spawned through the Agent tool, it works in its own fresh context window for as long as needed and returns just a synthesized final report to the parent. Codebase search, verification and doc writing are the guide's examples.